**Added by default or Required: what's the difference?**

*I'm setting Default access for a skill that a member published to our Claude organization. I'd like everyone to get it, but people who don't need it should be able to opt out. Which option?*

Choose **Added by default**. That option lets members turn the skill off. **Required** is the alternative, and it keeps the skill on. An Owner on a Claude Team or Enterprise plan picks between the two under **Default access**, found in the row menu of the published copy in **Organization settings > Plugins**. The choice is the same for a member's published plugin. If your settings have a single **Plugins & skills** page, the options there are named **Installed by default** and **Required**.